**Project upgrades in reports by project tag**

A project upgrade creates a project with a `chan_` ID while the classic project, which bundles chats, keeps its `claude_proj_` ID. Its effect on a report by project tag in Claude Platform's Usage and Cost Analytics API (beta header `analytics-usage-cost-2026-08-24`) depends on whether the upgrade copied the classic project's tags:

- **Tags copied:** Both IDs' usage is under the same tag value until a tag changes on one of them.
- **Tags not copied:** Usage under the `chan_` ID from before a tag is set on that ID has no tag value.